Limiting what one repository spends on Claude Code's PR Steward starts on the **Claude Ship** page: click **Edit** beside the repository, then change its spend cap or its monthly spend limit. Limiting PR Steward's own monthly spending happens on a different page. Open **Organization settings > Usage**, look under **Services**, and change the limit in the **PR Steward** row. An organization that has never turned PR Steward on won't see the row yet, because it shows up after the first time the feature is turned on.